Called away to meetings, a product analyst named Theo leaves a Slack thread with Claude untouched for a long stretch. He worries that the exchange is gone and starts drafting a full recap to paste into a new thread.

He can reply in the old thread instead. In Claude Tag, Anthropic's Slack app, each thread's session gets its own sandbox, where Claude does the work. That sandbox is released after a quiet period, but the conversation stays in the thread. A later reply continues the session, with one limit: this holds for as long as the session is kept. Theo should return to the original thread and post his follow-up there, bearing in mind that the sandbox may have been released during the gap. A new thread would be a different session.